**Enabled tools in a Claude Agent SDK agent**

Enabling a tool in a Python Claude Agent SDK agent makes it available; whether it gets used is left to the agent's model. Anthropic's Agent SDK workshop (anthropics/agent-sdk-workshop) gives two reasons a tool may go unused. The request may not require it, as with "say hi". Or the system prompt may not encourage tool use: the workshop's starter prompts include that nudge, and a rewritten prompt may have dropped it. Explicit wording helps, for example "Use your research tools to find...".